**`agent.custom_tool_use`: the only call type the Python reference loop executes**

`agent.custom_tool_use` is the Claude Managed Agents (beta) session event for a call to a custom tool, and it is the one kind of call that the Python reference tool loop executes on the client. That loop, which needs Python 3.11 or later and `anthropic` 2.19.0 or later, also tracks `agent.tool_use` (built-in tools) and `agent.mcp_tool_use` (MCP tools). For those two it asks for approval when the state is `ask` and otherwise takes no step.

```python
if state == "ask":
    return confirm
if call.type != "agent.custom_tool_use" or state in ("deny", "closed"):
    return None
```